Diego consults for several companies and switches between their Claude Platform setups during the day. Before his admin script changes anything, he wants it to print whose account it is talking to. So far he has relied on a sticky note on his monitor.

The Anthropic Python SDK offers `client.organization.retrieve()` for this check. It calls GET /v1/organizations/me and returns an `OrganizationInfo` object.

```python
# client is the SDK client
info = client.organization.retrieve()
print(info)
```

Most `retrieve` methods in the SDK need an ID, as `client.organization.invites.retrieve(invite_id)` does. This one takes no arguments, and its path ends in `me` where an identifier might otherwise appear. Diego therefore doesn't need an organization ID in order to make the call. He puts the two lines at the top of his script and reads the printed `OrganizationInfo` before continuing.